On the train to a job site, an electrician named Rafael tried to claim the paid Claude time his daughter had bought him. He did it from the Claude app on his phone and got an error, tried twice more, and began to suspect the present was broken.

The first thing to check is where he is signed in. A Claude gift subscription can only be redeemed on the web, not in the Claude mobile app, so anyone who sees an error while redeeming should make sure they are signed in to Claude on the web. Rafael opens a web browser, signs in to his Claude account there, and then either clicks "Redeem your gift" in the email or enters his gift code at claude.ai/gift/redeem.